A platform engineer has spent two weeks running a dependency-update agent in staging, and it has stopped asking for new network access. She wants to move it to production with its permissions locked.

In the NVIDIA OpenShell policy reference (`managed-agents/self-hosted-sandboxes/openshell-policy` in anthropics/claude-quickstarts), that step is called Freeze. It sits between Discover (staging) and Run (production). She commits `policy.yaml`, the starting policy, and sets `proposals: false`, which is the default. She restarts the reviewer service, because it reads `agentpolicy.yaml` only when it starts.

Then the ceiling, the signed file stating the most network access a session may hold, gets narrowed to what Discover showed the agent needs. It keeps room only for what the agent is expected to need next, and it is signed again. A ceiling much wider than the starting policy buys nothing in Run, where nothing can grow into it.